An engineer at a freight-routing company has just changed his workspace's data settings. He now searches the Claude Console for a switch that starts logging when Anthropic staff view the data, and he can't find one.

He doesn't need a switch. Access Transparency, the record of each time someone at Anthropic views an organization's data, turns on automatically with Enterprise Frontier Safeguards (EFS) or Enterprise Data Controls, and it can't be turned off. EFS lets an organization bring its own storage and do its own review. Enterprise Data Controls, in beta on Claude Platform, lets it turn off Anthropic Human Review.

This automatic behavior holds on Claude Platform, Claude Models on Google Cloud (Anthropic managed) and Claude Platform on AWS, where it takes effect workspace by workspace. Recording begins within 2 hours after Access Transparency turns on.